**Q: New estimator here. How does the quote-build skill price material if it can't see what we've paid before?**

In the Claude for Manufacturing plugin, quote-build ordinarily prices material at the amount actually paid on a named purchase order. When purchase-order history is not available, it falls back to one of two things: a current supplier quote, or a figure that someone supplies. In both cases the skill gives the date of that price alongside the number. So if you are quoting without purchase-order records, have a supplier's current quote or your own material figure ready, along with the date that it applies to.